**Including long instructions and examples in every Claude API request**

A developer may want each request to Claude to carry thorough instructions and a set of example responses, since that extra material improves the quality of all the answers Claude returns. The Claude API makes this more workable by letting that context be saved once and used again on subsequent calls. The feature that saves and reuses prompt context in this way is called prompt caching.